**The `system` prompt and reminders as preserved-thinking fixes**

The `system` prompt is one of the things a `thinking` block's `signature` records on Claude models with preserved thinking, such as Claude Sonnet 5.5. Moving a file out of `system` can therefore be part of a preserved-thinking fix, and so can sending fewer reminders. Neither change is behavior-preserving, because each alters what Claude is told or trusts. Both need to be validated with the project's eval. The exception is a change that serves as a safety fix: it proceeds without waiting for an eval.